**Q: I'm new to Claude Code Desktop. I let Claude use an iPhone simulator while trying things out, and now I'd rather it couldn't control simulators at all. Is there something I can change myself?**

Yes. Turn off simulator access in the desktop app's settings, and Claude's iOS Simulator tools are taken away. These are the tools Claude uses to control a simulated iPhone or iPad, for example to tap, type, and take screenshots of your app.

The tools belong to the iOS Simulator pane, which is in public beta in Claude Code Desktop on macOS and shows your app running in Apple's iOS Simulator next to the conversation.